Validate Plugin Marketplace Repository and Validate Plugin Marketplace Archive are the two validation endpoints of the Claude Plugins API, and they differ in where the marketplace comes from. The Repository endpoint checks a plugin marketplace held in a public GitHub repository. The Archive endpoint (`POST /v1/organizations/plugin_marketplaces/validate_archive`) checks one uploaded as a `.zip` file. Both are limited to Claude Enterprise organizations that do not have HIPAA readiness enabled.